Fourteen DevExpress WinForms topics are gathered into one Claude marketplace plugin. The grid and tree components among them are the Data Grid, Tree List, Pivot Grid and Property Grid. Charts, Scheduler, AI Chat, Data Editors and Loading Indicators are also on the list, along with Layout Management, Ribbon and Bars, Accordion, Tab Control and the MVVM Framework. DevExpress publishes these skills together as Dx Winforms.